**Isolating each session in its own container**

Sessions in a Claude Code self-hosted environment (public beta, Team and Enterprise plans) execute model-directed code, so each should get its own container before production systems are connected. The deployment recipes don't do this as written: up to four simultaneous sessions from one locked owner share a container. There are two fixes. On-demand runners are one, and they also keep the environment secret away from session-running hosts. The other is one container per session, changing the runner's `--capacity 4` to `--capacity 1`. That same value of `1` is needed whenever the Anthropic git proxy is added to a recipe.